**Q: Fix for "Couldn't verify your organization's policy for remote control" in Claude Code?**

Begin with the network, since the message means Claude Code couldn't fetch your organization's policy and has no saved copy on the machine. Until it confirms the policy, it keeps Remote Control, the connection from claude.ai/code or the Claude mobile app to your local session, switched off.

1. Restore your network connection first.
2. Restart Claude Code if the message says to.
3. Run `/remote-control`, or run the command that failed again.

If the message keeps appearing, run the diagnostic:

```bash
claude doctor
```

Read the `Organization policy` line in its output, which says why the policy didn't load.